**The effective range of a Claude Desktop SSH time limit**

Fifteen minutes is the shortest no-connection limit that a Linux host can enforce on Claude Desktop SSH remote sessions (6.6395.0 or later on each device), and 43200 minutes, or 30 days, is the longest. A setting of 10 is treated as 15, and 50000 as 43200. Fractions, negative numbers, `0`, and an empty file all count as errors. The unquoted whole number goes in the `unattendedLimitMinutes` key of `/etc/claude-desktop-ssh/settings.json`.